Status, labels and implementation tracking for a Model Context Protocol (MCP) proposal (SEP) fall to one Maintainer or Core Maintainer acting for the group that sponsors it. For a proposal backed by the Core Maintainer group, that individual is the designated Core Maintainer, and a Working Group lead can take the role if qualified. SEP-3398 (Release Cycle Updates, accepted 2026-10-14) has this person's name recorded in the SEP's Sponsor field.